# Worked example: announcing a Claude Desktop rollout in Claude for Government

Dana owns an organization in Claude for Government. In late September 2026 she prepares Claude Desktop for her members and writes them an email in Outlook.

**Choosing features.** Dana wants Chat, Advanced file analysis, and Cowork handled as one decision. She uses **Claude Desktop home** on the Config page, which release 2026.09.16.1 added to set those three together. Because it needs Claude Desktop 1.52386.0 or later, her email asks everyone to update.

**A second reason to update.** As of release 2026.09.22.1, the model picker left out any model that needs a newer version of the app until the app is updated. Dana mentions this so that members on older builds understand a shorter model list.

**Connectors.** Her analysts want to add connectors of their own. **Let members add their own connectors**, added in 2026.09.22.1 under Config > Integrations, is off by default and exists at the tenant, organization, and group levels. It gets turned on for the analysts' group.

**Approvals.** Dana reads the help text for **Require approval for each command** and **Require approval for each fetch**, updated in 2026.09.22.1. It explained that with both off, Chat and Cowork fetch pages and run shell commands without asking, which for Chat's shell commands was new since Claude Desktop 2.110.0. She wants prompts, so she turns both on.

**Recipients.** On the Users page she clicks **Copy user email addresses**, also from 2026.09.22.1 and available to organization owners and tenant admins. The page it opens covers everyone in the organization who has not been deactivated, separated by commas or semicolons. Dana takes semicolons for Outlook.